# `options.settingSources` in `resolveSettings()`

`options.settingSources` selects which filesystem sources `resolveSettings()` loads when it computes effective Claude Code settings. Its type is `SettingSource[]`, and by default all sources are loaded. An empty array, `[]`, skips user, project and local settings. Endpoint-managed policy is not controlled by this option and loads independently of it. `resolveSettings()` is an alpha function of the TypeScript Agent SDK.

```typescript
import { resolveSettings } from "@anthropic-ai/claude-agent-sdk";

const resolved = await resolveSettings({
  settingSources: ["user", "project", "local"],
});
```